**I grabbed the .deb for Claude Desktop on Debian. It'll update itself from inside the app, right?**

No. Claude Desktop on Linux (beta) doesn't update itself. Updates come with your system's regular package updates:

```
sudo apt update && sudo apt upgrade
```

A downloaded .deb doesn't opt your machine into those updates, so setting up Anthropic's apt repository is highly recommended. The file download is the fallback for people who can't install through apt. In that case, you download the .deb for your architecture (x64 or arm64) and run:

```
sudo apt install ~/Downloads/claude-desktop_amd64.deb
```

Since you already have the .deb, set up the apt repository so that new versions reach you with your other packages.